**What exactly is Legora, and which Anthropic product does it use?**

Legora is a legal technology company based in Europe. It builds AI-powered tools meant to help law firms and in-house legal teams work more efficiently. In Anthropic's customer story about the company, Legora is listed in the legal industry, its company size is given as small, and the Claude Platform is named as the product it uses. Its CEO is Max Junestrand. Claude runs throughout Legora's platform, where it powers assistant tools, document review and intelligent workflows for lawyers.